**Enterprise Admin API key: two handling rules**

The Enterprise Admin API key for the Claude Tag API (beta, Claude Enterprise only), which configures Claude in Slack, comes with two rules: don't share it, and don't check it into source control. Both matter because the key is the organization's and stays valid after its creator departs. This Python SDK code contains no key; it's read from `ANTHROPIC_API_KEY`:

```python
client = anthropic.Anthropic()

workspaces = client.beta.organization.claude_tag.slack_workspaces.list()
```